**`low` effort: kept for Claude Opus 5, rejected from a Claude Sonnet 5 start**

`low` effort, a Claude API setting that trades intelligence for cost, got opposite verdicts in Anthropic's two tau2-bench retail searches with the Claude API skill's `hillclimb` command on September 6, 2026. The first search kept it for Claude Opus 5. The second began from Claude Sonnet 5 at default effort, 79.5% at $0.062 USD, and there `low` scored 77.2%, under the 78.9% floor, and missed the 15% cost gate. That search adopted no change at all, after about 19 evaluation runs and $120 USD.